The draft-content skill in Anthropic's marketing plugin (GitHub repository anthropics/knowledge-work-plugins) lists six inputs for Claude to gather from the user: content type, topic, target audience, key messages, tone and length. Target audience covers role, industry, seniority and pain points. Key messages are 2-4 main points or takeaways. Length is a target word count or format constraint, such as "1000 words", "280 characters" or "3 paragraphs". Tone is optional if a brand voice is configured. When an input has not been provided, the skill instructs Claude to ask before proceeding.